**Prerequisites of the Daytona demo**

The Daytona demo in anthropics/claude-quickstarts, which runs each managed-agent session in its own Daytona sandbox, has five prerequisites. It needs Python 3.11+, a Daytona API key, the `ant` CLI at version 2.0 or later, and `jq`. The fifth is authentication, which can be done in either of two ways: run `ant auth login` once, or export `ANTHROPIC_API_KEY` in the shell.